A graduate student paying for a difficult question-answering experiment from a small grant wonders whether the top setting is always worth its price. Anthropic's article "Reducing cost and improving performance with Claude Platform" shows a case where the final step was not. Effort is the setting that tells Claude how hard to work. On Humanity's Last Exam (without tools), Claude Fable 5.1 scored about 53% at low effort for about $0.30 per question and about 61% at max effort for about $2.23, according to Anthropic. The curve was steep, but its last step diminished: going up to max added about half a point for 46% more cost. That gain was inside the benchmark's run-to-run noise, so the extra spending bought no measurable improvement.